CC BY-NC-SA 4.0 is the license to check for anyone who wants to know the terms of release for the materials in Claude Academy's AI Fluency for pK-12 Train the Trainer course. As for who holds the rights, the copyright is dated 2026 and names Anthropic together with the American Federation of Teachers.